**Enterprise authentication for Claude connectors**

Enterprise authentication doesn't call for one OAuth application per customer. Enterprise customers connect to a remote MCP server through the same OAuth application that every other user does, with the exception of a listing that asks for credentials at connection time. Limits on what a given user can reach belong in the service's own per-user permissions, and a per-tenant OAuth app isn't the tool for setting them.